**Worked Example: Undoing an Unwanted Memory in Claude Managed Agents**

Built-in memory lets agents on Claude Managed Agents carry lessons from one session to the next. According to Anthropic, Netflix's agents use it to keep insights that took multiple turns to uncover, along with corrections a human made mid-conversation, instead of having prompts and skills updated manually. A saved lesson that turns out to be wrong needs a remedy, and this hypothetical case shows the controls available.

**Situation.** A developer notices that an agent has saved a mistaken note to memory.

**Finding the origin.** All changes to memory are tracked in a detailed audit log. The developer consults it to learn which agent wrote the note and which session it came from.

**Choosing a fix.** The developer can roll back to an earlier version that predates the note, or can redact content from the history.

These controls belong to a design built for enterprise deployments, which also includes scoped permissions and full programmatic control. Rakuten's account ties oversight to results. Its task-based long-running agents learn from every session and avoid repeating past mistakes, and Rakuten reported 97% fewer first-pass errors, 27% lower cost and 34% lower latency. Rakuten added: "because memory is workspace-scoped and observable, continuous learning stays under our control."